A follow-up that reaches an idle thread in a Claude Code project makes that thread re-read its entire conversation. Once the idle period has passed the cache lifetime, handing new work to the old thread can therefore use more than beginning again. In that case, tell Claude to start a fresh thread for the task. Threads are the sessions Claude runs for each task in Projects, which is in public beta on Pro, Max, Ultra, Team, and Enterprise plans.